`not_found_error` (404) from the Compliance API's Security posture endpoint has two families of causes. In one, `organization_id` is not a UUID or names a nonexistent, deleted or parent organization, one under another parent, or one outside a single-organization key's coverage. In the other, the organization is not on Claude Enterprise, Security posture is unavailable (as with a Claude Console organization), the page is turned off, the endpoint does not serve the organization, or the availability check failed, after which a later request can succeed. Every case shares one body with a nonexistent path. Do not retry at once or infer zero failed controls.